# How to Configure a Single-Tenant Microsoft Entra App for a Claude Desktop Managed MCP Server

These steps are for an administrator whose remote MCP server signs users in through a single-tenant Microsoft Entra app. They take place in the Enterprise Admin Console, on the **Connectors** page under **Desktop 3P**, in the server's entry under **Managed MCP servers**.

1. Set the **OAuth** menu to **Bring your own client**. The fields in the following steps don't appear under any other setting.
2. Copy the client ID from your app registration into **Client ID**.
3. Enter your Directory (tenant) ID in **Tenant ID**. A GCC High or DoD tenant is the exception: leave **Tenant ID** empty and put the tenant's issuer in **Authorization server**.

   ```json
   ["https://login.microsoftonline.us/<tenant-id>/v2.0"]
   ```

4. Fill in **Scope** with the scopes for the authorize request, separated by spaces. An empty **Scope** normally makes Claude Desktop request whatever scopes the server advertises, but the field becomes mandatory once **Tenant ID** is set. It is also mandatory with **Omit resource parameter** or either **Auto-connect** switch.
5. Review **Sign-in flow**, which shows up after **Tenant ID** has a value. It starts on **System browser**. If your devices have the OS identity broker, select **OS identity broker (WAM / Company Portal)**.
6. Leave **Callback host** and **Callback port** empty. Those two fields exist for registrations whose redirect URI uses `localhost` or a port other than `53280`, and Microsoft Entra ID accepts any loopback port.

The console has no connection test for MCP servers, so sign in to Claude Desktop as a member of the organization and sign in to the server yourself before announcing it.